**Q: I always took it for granted that speed is something I choose once, and that a fallback attempt needs no thought. Does fast mode complicate that?**

It deserves a check. On Claude Platform, fallback is another model taking over a refused request, and when fast mode is involved, documented rules say which speed the fallback attempt runs at. What you need to set is also given separately for each way of falling back. The platform has server-side fallback, driven by the `fallbacks` request field, and client-side fallback, run by SDK middleware. Identify the way your application falls back, then read Anthropic's reference page "Fallback with fast mode" for the speed that applies and the settings for your case.